While reviewing a pull request, a backend developer notices that a teammate added an extra beta flag to the Terraform block that lists their vaults. He wonders whether the new flag replaces the one sent by default.

It does not. In the Anthropic Terraform provider, which is in public beta, the `anthropic_beta_vaults` data source always sends `managed-agents-2026-04-01` in the `anthropic-beta` header. Its optional `betas` argument, a List of String, only adds values. The header then carries that fixed value, the values in the provider's own `betas`, and those given on the data source.

```hcl
variable "extra_betas" {
  type = list(string)
}

data "anthropic_beta_vaults" "all" {
  betas = var.extra_betas
}
```

The teammate has no need to put `managed-agents-2026-04-01` in that list, since it is sent whether `betas` is set or omitted.